For a first weekend project, a birdwatcher is writing a small Python command-line helper that sends a message to Claude and prints the reply, but only if Claude actually finished it.

The value to look for is `end_turn`, the most common stop reason in the Claude Messages API. It appears in the response's `stop_reason` field and means that Claude completed its response naturally. Because `content` is a list of blocks, the script loops over it and prints only blocks of type `text`:

```python
client = anthropic.Anthropic()

response = client.messages.create(
    model="claude-opus-5-6",
    max_tokens=1024,
    messages=[{"role": "user", "content": "Hello!"}],
)
if response.stop_reason == "end_turn":
    for block in response.content:
        if block.type == "text":
            print(block.text)
```

The pattern has one limit. It doesn't wait for async tool calls, so if the helper later answers a tool call with `status: "running"`, Claude can end its turn while that call is still unfinished.